# Worked example: preflight on a COBOL system

Suppose a team runs the code-modernization plugin's `modernize-preflight` command on a system it calls `billing`, so the code is at `legacy/billing`. The command's instructions lead Claude through these steps.

**Detecting the stack (Check 1).** Claude fingerprints the tree from file extensions and manifests, covering languages, build system, and deployment and config descriptors. In this example it reports COBOL and gives a rough file split.

**Reading the build definition (Check 3a).** Something already builds the system, so Claude looks for that definition before compiling anything. Candidates include build JCL procs, a `Makefile`, a `Jenkinsfile`, `azure-pipelines.yml`, `.gitlab-ci.yml` and `.github/workflows/`. The command regards the build definition as the most honest record of the pinned toolchain, of where dependencies really come from, and of what a naive build skips. Claude quotes the pinned version and the dependency source and flags anything bespoke.

**Level 1 smoke test (Check 3b).** One representative file is syntax-compiled with GnuCOBOL:

```
cobc -fsyntax-only
```

This level catches missing copybooks and includes, dialect flags, and fixed versus free format. If it fails on a missing copybook, Claude reports the actual error and diagnoses it. The command calls a failed smoke test its most valuable output.

**Level 2 smoke test.** For a stack with a build system, Claude restores and builds one whole small project the way CI does, since a single-file compile misses private feeds, code generation, shared props and pinned SDKs. If `billing` is a mainframe stack with no local runtime, Level 2 is impossible. That is recorded as a fact, not a failure, and equivalence checking falls back to recorded traces.